**Q: I've always pictured an AI chatbot as a smarter search engine that looks up the answer for me. Is that about right?**

A better comparison is a vastly sophisticated autocomplete. According to the AI Capabilities and Limitations course on Claude Academy, generative AI is closer to that than to a search engine, because it writes each answer word by word from what tends to come next. The course names this property Next Token Prediction. It is the single source of two things that people often treat as unrelated: the fluency of the text and the hallucinations (fabricated content) in it. The process that makes a reply read smoothly is the same one that can produce an invented date.